Composition keywords like `anyOf`, `oneOf` and `allOf` had no place in Model Context Protocol (MCP) tool argument schemas before SEP-2106, a proposal created on 2026-01-06 that later reached Final status. The cause was a narrow definition of `inputSchema`, which permitted `type`, `properties` and `required` and no other field. A matching restriction applied to a tool's output description, `outputSchema`: it had to be `type: "object"` and could add only `properties` and `required`.